The `ant` command-line client for the Claude API launched on April 8, 2026. Anthropic listed three things that it enabled. It made interaction with the Claude API faster, it integrated natively with Claude Code, and it allowed API resources to be versioned in YAML files. The tool is referred to as the `ant` CLI.